Three launch forms cause Claude Code to fire a hook event that doesn't run on every start: `claude --init-only`, `claude -p --init`, and `claude -p --maintenance`. In the last two, `--init` and `--maintenance` are paired with `-p`, the flag for non-interactive mode. Hooks are user-defined handlers that Claude Code executes at fixed points in its lifecycle, and the event these launches trigger is named `Setup`. Anyone attaching work to it should expect that work to happen only on those explicit launches.